**The Workflow tool result**

The result of Claude Code's `Workflow` tool reaches a Python Agent SDK program as a `ToolResultBlock` inside a `UserMessage`. Its plain text mentions the path of the persisted orchestration script and the workflow's task ID. Regular expressions can scrape both values, but this is a convenience suited to demos, not a stable API.

```python
SCRIPT_PATH_RE = re.compile(r"Script file: (.+?\.js)")
TASK_ID_RE = re.compile(r"Task ID: (\S+)")

text = block.content if isinstance(block.content, str) else str(block.content)
if match := SCRIPT_PATH_RE.search(text):
    script_path = match.group(1)
    task = TASK_ID_RE.search(text)
```